**My Managed Agents event handler reads `id` and `processed_at` on everything and splits the type on a dot. Will enabling previews break it?**

It will need a special case. In Claude Managed Agents (beta), the two preview events, `event_start` and `event_delta`, differ from persisted events: neither has an `id` or a `processed_at` of its own. The only identifier they carry is the `id` of the event being previewed, found at `event.id` on `event_start` and at `event_id` on `event_delta`.

Their type strings are different too. Persisted events follow a `{domain}.{action}` convention, as in `agent.message` or `session.status_running`, and the preview types are the exception, with no dot. Branch on those two types before your generic handling runs.